**From requirements to parameters: building a code-change team (Claude Managed Agents, beta, Python SDK)**

Each requirement below maps to one place in the calls that set up a coordinator, the agent that delegates in a multiagent session. The type is `multiagent_20261001`; Amazon Bedrock accepts only `coordinator`.

**"One lead directs a reviewer and a test writer."** Pass `multiagent` as its own top-level argument to `client.beta.agents.create()`, beside `name="Engineering lead"`, `model="claude-opus-5-6"`, `system` and a `tools` list holding `agent_toolset_20260401`. It is not an entry in `tools`.

```python
multiagent={
    "type": "multiagent_20261001",
    "subagents": {"type": "enabled",
                  "predefined_agents": [reviewer.id,
                                        {"type": "agent", "id": test_writer.id, "version": 4},
                                        {"type": "self"}],
                  "inline_agents": {"type": "disabled"}},
    "workflows": {"type": "enabled", "predefined_agents": [reviewer.id],
                  "inline_agents": {"type": "disabled"}},
}
```

**"Reviews go to the reviewer, tests to the test agent."** The `system` prompt says so.

**"Large changes are reviewed in parallel."** This is a job for dynamic workflows, runs that handle work with many pieces. They would be on even if `workflows` were absent. Write `{"type": "enabled"}` explicitly and add the prompt line: "For a change across many files, start a workflow run that reviews them in parallel." A team that does not want workflows, or must hold cost down, sends `{"type": "disabled"}`.

**"Our service starts the team with one call."** The session names only the lead, stored here as `orchestrator`, because its config already holds the roster.

**"Spending stops at $25."** A coordinator with workflows on should run under a session budget, with the amount given as a string of cents:

```python
session = client.beta.sessions.create(
    agent=orchestrator.id, environment_id=env.id, async_tools={"type": "enabled"},
    budget={"type": "limit", "max_list_cost": {"amount": "2500", "currency": "USD"}},
)
```